**Order of Work in the algorithmic-art Skill**

Anthropic's algorithmic-art skill, part of the anthropics/skills GitHub repository, has Claude move from a user's request to p5.js generative art in stages.

**First, the philosophy.** Claude is told to produce a .md file containing the algorithmic philosophy, a computational worldview to be expressed in code. It is 4-6 paragraphs of poetic computational philosophy with no repeated points. It gives the next Claude room to interpret it creatively, and it stresses again and again that the finished algorithm must feel meticulously crafted by a top expert in computational aesthetics.

**Next, the conceptual seed.** Before the algorithm is implemented comes a step named "deducing the conceptual seed". Claude is to find the subtle conceptual thread in the original request and weave it, as a niche reference, into parameters, behaviors and emergence patterns. The reference should deepen the work without announcing itself. Viewers familiar with the subject should sense it intuitively, and everyone else simply experiences a masterful generative composition.

**Then, Step 0 of implementation.** No HTML is written until Claude has used the Read tool on `templates/viewer.html`. That file serves as the literal starting point rather than as inspiration.

**Finally, the code.** The first technical requirement is seeded randomness, which the skill labels the Art Blocks pattern. This numeric seed is a different thing from the conceptual seed, and its purpose is reproducibility:

```javascript
// ALWAYS use a seed for reproducibility
let seed = 12345; // or hash from user input
randomSeed(seed);
noiseSeed(seed);
```

The value may be a fixed number or a hash from user input, and both `randomSeed` and `noiseSeed` receive it.